**Per-message effort: the three steps**

Per-message effort, a Claude API beta on select models, changes the effort level partway through a conversation. A request that uses it does three things:

1. It adds a `role: "system"` message to `messages`, with empty `content` and the new level in `output_config.effort`.
2. It sends the beta header value `mid-conversation-output-config-2026-07-01`.
3. It keeps the top-level effort value exactly as before.

The added message looks like this:

```json
{"role": "system", "content": [], "output_config": {"effort": "low"}}
```